Ingrid maintains a tutoring chat in which conversations run for dozens of turns. Each new request resends the whole history, including Claude's own long explanations, and she wonders whether the replies have to be reprocessed every time along with the students' questions.

They can be reused through prompt caching. A Claude cache breakpoint spans messages, and it can cache assistant messages as well as user messages. When Ingrid adds `"cache_control": {"type": "ephemeral"}` to a text block late in the conversation, everything up to that point is cached: earlier student questions and earlier assistant answers alike. The block must be written in longhand, as a list of content blocks. A follow-up request reads from the cache only if all content up to and including the breakpoint is identical, so her code should leave earlier turns unedited.